"Nothing is ever stored, under any circumstances" reads the draft help text for a crossword-hint app. Its developer knows that the company has a no-storage agreement with Anthropic for the Claude API and wants the sentence to be accurate.

The agreement is legacy zero data retention (Legacy ZDR), and its promise is more specific than the draft. Under Legacy ZDR, Anthropic does not store customer prompts or responses at rest after the API response is returned, except where needed to comply with law or combat misuse.

An accurate rewrite keeps three parts: the data involved (prompts and responses), the timing (after the response is returned), and the two exceptions (law and misuse). Coverage also depends on the feature, as listed in Anthropic's feature eligibility table. What Anthropic still retains under a ZDR agreement is described in its zero data retention article on privacy.claude.com.